No attestation existed for a security control until someone recorded one, stating that the control is missing and that the organization will accept the risk. An attestation is a person's recorded statement about a control, which is a recommended setting or practice. The Compliance API Activity Feed expresses this Security posture change with two values. Recording a statement where there was none shows as `"action": "attested"`, and the missing control with accepted risk shows as `"status": "accepted_risk"` (Accepted risk).